**Task augmentation is per request type and optional for servers (SEP-1686)**

Task augmentation, as designed in the Model Context Protocol (MCP) proposal SEP-1686 (created 2025-10-20), means adding task metadata to a request so that its result can be fetched later. Each server chooses which requests support it. When a server doesn't support tasks for a given request type, it ignores the task metadata and processes the request normally. Servers can therefore add task support incrementally, beginning with high-value operations, with no protocol changes or version negotiation. SEP-1686 is a historical record of the experimental tasks feature in the `2025-11-25` specification.